**Q: A colleague told me URL mode elicitation replaces MCP authorization as the way clients log in to servers. True?**

That's mistaken. According to Model Context Protocol proposal SEP-1036 (created 2025-07-22, status Final), URL mode elicitation works within the existing MCP authorization framework, and MCP authorization is not affected by it. MCP authorization covers the client's authorization to the server. URL mode elicitation, which sends the user to a URL in the browser, gives a server a mechanism for things like OAuth flows with third-party services. The proposal keeps client-to-server authorization separate from server-to-third-party authorization, and it follows MCP's Security Best Practices regarding token handling. As a Final proposal it is a historical record, and the current MCP specification is authoritative.